**Q: I'm tidying our onboarding doc and want to strip the single quotes from `ant '@completion' zsh`. They look like noise. Any harm?**

Leave them in. PowerShell treats an unquoted `@completion` as a variable and drops it, so the argument never reaches `ant`. A teammate who copies your unquoted line and swaps in `pwsh` would hit exactly that. The Anthropic CLI provides shell completion for four shells, and the quoted form is the one to write down for each:

```sh
ant '@completion' zsh
ant '@completion' bash
ant '@completion' fish
ant '@completion' pwsh
```

The last argument names the shell, and `pwsh` is the value for PowerShell.